Working at the event level is useful when a streamed Claude API request includes tools and the Ruby program wants more than plain text. The Ruby SDK delivers raw events and helper events together in one iteration. To receive them, open a new stream with `client.messages.stream`, passing `tools:`, and call `stream.each` on it.

```ruby
# stream is a new stream created with tools:
stream.each do |event|
  print(event.partial_json) if event.is_a?(Anthropic::Streaming::InputJsonEvent)
end
```

The `is_a?` check limits printing to the events that hold tool input fragments.